Running `ant auth login --scope org:admin` yields an OAuth access token that carries the `org:admin` scope, and a workload identity federation (WIF) rule is the other way to obtain one. A token of this kind is what the Claude API asks for on `DELETE /v1/organizations/service_accounts/{service_account_id}/workspaces/{workspace_id}`, the Remove Workspace From Service Account endpoint. Since that endpoint rejects Admin API keys, use one of these two methods before trying to remove a service account from a workspace.